Having connected your GitHub Enterprise account on claude.ai doesn't let Claude reach your GitHub Enterprise Server repositories from a channel, since personal connections don't apply there. For channel work, Claude Tag treats such a host just as it treats github.com: Claude uses only the repositories granted for that channel, and those grants are made through bundles.